An article needs at least one author, and its publication date should be formatted as a date. In the Claude Java SDK, constraints like these reach a structured outputs schema through Swagger Core (OpenAPI 3) annotations: `@ArraySchema(minItems = 1)` for the list and `@Schema(format = "date")` for the string. They can be combined with Jackson annotations, but Jackson takes precedence wherever both set one schema field.

```java
import io.swagger.v3.oas.annotations.media.ArraySchema;
import io.swagger.v3.oas.annotations.media.Schema;

static class Article {
    @ArraySchema(minItems = 1)
    public List<String> authors;

    @Schema(format = "date")
    public String publicationDate;
}
```